Claude Managed Agents, the MCP connector, Agent Skills and programmatic tool calling share one limitation: none of them is supported on Amazon Bedrock's `bedrock-runtime` endpoint. The last three are grouped as agent infrastructure, and Claude Managed Agents is unsupported as a separate item. An application that depends on any of the four can't use that feature when it calls Claude through this endpoint, whether it goes through the `InvokeModel` API or the `Converse` API.